**The `claudeMdExcludes` setting in Claude Code**

`claudeMdExcludes` is a Claude Code setting that lists CLAUDE.md instruction files to skip, identified by path or glob pattern. Matching files never load. The setting matters when you start Claude from the repository root, because each subdirectory's CLAUDE.md can then load on demand during the session. It is intended for directories you never work in, with other teams' packages, legacy code, and vendored subtrees as typical cases.